Non-Obvious Patterns is the criterion in the claude-md-improver skill's rubric that checks whether a CLAUDE.md file captures a project's gotchas and quirks. Its maximum of 15 points goes to files where known issues are documented, workarounds are explained, edge cases are noted, and unusual patterns come with a "Why we do it this way". Some documented patterns earn 10, minimal pattern documentation earns 5, and a file with no patterns or gotchas earns 0. The skill is part of the CLAUDE.md Management plugin.